A data analyst at a logistics firm tests his document chatbot by checking whether each reply matches an expected sentence. Good replies keep failing because they use bullet points or different words.

An LLM judge, meaning a model that compares a generated answer with a reference answer, suits this better. In the recorded evaluation of the Claude Cookbook's retrieval augmented generation (RAG) guide, published July 2, 2024, Claude 3.5 Sonnet served as judge and graded substance over wording. It passed answers that were phrased differently, formatted as bullet points, or padded with extra detail that contradicted nothing. It even passed one answer that named `voyage-code-2` and its 17% performance claim while omitting a remark about general-purpose corpora, calling that detail supplementary. Omitting critical information, however, still got an answer marked incorrect.